**We're moving a cache-heavy workload from Claude Opus 5.6 to Claude Mythos 5.1. Base input is 2.5 times higher, so cache reads go up 2.5 times too?**

They rise far less, because the cache read percentage differs by model. Reading from the prompt cache on Claude Opus 5.6 costs 5% of its $4 base input price, or $0.20 per million tokens (MTok). On Claude Mythos 5.1, which requires verified access, it costs 2.5% of $10, or $0.25 / MTok.

The rates as a share of base input are:

- **2.5%:** Claude Mythos 5.1, Claude Mythos 5.2, Claude Fable 5.1, Claude Fable 5.2
- **5%:** Claude Opus 5.6, Claude Opus 5.5, Claude Sonnet 5.6, Claude Sonnet 5.5
- **10%:** other models